**We're bumping into our input-token rate limit on the Claude API. Surely cached tokens count the same as fresh ones?**

On most models they don't. Tokens served as prompt cache reads do not count toward input-token rate limits on the Claude API, with Haiku 3.5 as the documented exception. Consult the rate-limits documentation for the details on your model.

This gives you a second reason to keep cache entries alive across gaps in traffic. A request that hits a live entry has its cached portion left out of the input-token count, so effective throughput can rise while cost falls. For gaps of 5 to 60 minutes, the 1-hour TTL (time-to-live) keeps an entry available; on Claude Fable 5.2, Claude Fable 5.1 and their Mythos counterparts, a `max_tokens: 0` keep-alive request is usually the cheaper route.